Samuel's customer-support bot is written in Go and sends Claude many similar requests. He has been guessing at how caching behaves by comparing his own logs by hand, and his team prefers to build on generally available features.

Cache diagnostics fits this need. Version 1.76.0 (2026-09-28) of the Anthropic Go SDK made cache diagnostics generally available (GA). The feature appeared as `diagnostics` in two places:

- on `MessageCreateParams`, the parameters for creating a message
- on `Message`, the message object that comes back

Samuel upgrades to 1.76.0 or later, uses `diagnostics` on the request parameters when he creates a message, and reads `diagnostics` on the returned `Message`. Since the 2026-09-28 release marked the feature GA, it meets his team's preference, and 1.76.0 is the version to record as the bot's minimum for it.